When AWS credentials already sit in `~/.aws/credentials` or in `AWS_ACCESS_KEY_ID` and `AWS_SECRET_ACCESS_KEY`, a Rust program can call Claude on Amazon Bedrock's `bedrock-runtime` endpoint without putting keys in code. The Anthropic Rust SDK picks them up through the default AWS credential providers when the client is created with `bedrock::ClientBuilder::from_env()`, followed by `.region(...)` and `.build()?`.

```rust
use anthropic::{
    platforms::bedrock,
    types::messages::{MessageCreateParams, MessageParam},
};
// ...
let client = bedrock::ClientBuilder::from_env()
    .region("us-west-2")
    .build()?;

let params = MessageCreateParams::builder()
    .model("global.anthropic.claude-opus-5-6")
    .max_tokens(256)
    .messages([MessageParam::user("Hello, world")])
    .build();
let message = client.messages().create(params).await?;
```

A model numbered 4.6 or lower also requires `.default_header("anthropic-version", "bedrock-2023-05-31")` on the builder.